Step 5 (Output) of k12-check-for-understanding, a skill in Anthropic's k12-teacher-skills repository that builds short formative math checks, happens in the same turn that Step 4 completes. Claude first reads `references/output.md` in full. It then checks whether its artifact tool can create an artifact from a published type and, if so, looks at the type list. When Slides is listed, Claude reads `rendering/claude-artifact.md` and makes the check that way. When Slides isn't listed, or no such tool exists, Claude writes both files, the student check and the teacher guide, to `$OUTPUT_DIR`.